**Testing the secret manager from an Arm machine that runs Compose**

Suppose that self-hosted Claude Managed Agents runs in Docker Compose on an Arm machine, and its secret manager setup needs checking. The check belongs in the server's container, and the path to the binary uses the `linux_arm64` directory:

```bash
docker compose exec cma-server /opt/cma-server/bin/linux_arm64/cma-server validate-store -config /etc/cma-server/config.yaml
```

Off Arm, that directory is `linux_amd64`. Either path reaches the same subcommand, `cma-server validate-store`.